**Q: So after the audit in Anthropic's single-agent-loop-kit, Claude suggests an order of work and then asks me to confirm something, is that it? I want to know what I'll be on the hook for.**

That's right. The check-in that ends the audit step has a Recommend part, where Claude gives the order in which it would work the plan and explains why. It also has a Need part, which puts one question to you: "Are these verdicts right?" The verdicts are the audit's decisions for each agent: `main`, `fold`, `merge:<other>`, `as-tool` or `keep`. To help you answer, the Found part of the same check-in shows the verdict table and the verdicts Claude is least sure of.